Only a positive number or `-1` is valid when setting truncation on a Claude Platform Compliance API transcript request. A positive number is a count of bytes, `-1` stands for the server maximum, and something like `0` is refused with a 400 `invalid_request_error`. The rule is identical for sessions on users' machines (`GET /v1/compliance/apps/sessions/local/{session_id}/messages`) and sessions in the cloud (`GET /v1/compliance/apps/sessions/remote/{session_id}/messages`). The two parameters it governs are `tool_use_input_max_bytes` and `tool_result_max_bytes`.